**`maxProseWidth` setting in Claude Code**

`maxProseWidth` is a Claude Code setting that was added in version 2.1.282 on September 24, 2026. It puts a cap on how wide Claude's prose runs in wide terminals. The cap applies to prose only: tables and code blocks are not narrowed by it and continue to use the full width of the terminal.